**Which array grows when a tool is granted or revoked?**

To grant or revoke a tool between turns while the cached prefix survives, a Claude API application adds to `messages[]` and sends `tools[]` as before. What it adds is a system message carrying the change, shown here as a Python dict:

```python
{"role": "system", "content": [
    {"type": "tool_addition", "tool": {"type": "tool_reference", "name": "get_forecast"}},
]}
```

Here `get_forecast` must already be declared. A revocation uses `tool_removal`, and that message has to end the list or come immediately ahead of an assistant message. This is the mid-conversation tool changes beta, enabled by `mid-conversation-tool-changes-2026-07-01` or `inline-tools-2026-09-15` and unavailable on Claude Sonnet 5.